Suppose you have a plugin in `./my-plugin` and want it to show up in Claude Code's plugin listing as a session-only plugin. The loading flag and the listing go together in a single command, as in the example below, where the flag comes before `plugin list`. Either of the session-loading flags qualifies a plugin for that group in `claude plugin list` output: `--plugin-dir` or `--plugin-url`.

```bash
claude --plugin-dir ./my-plugin plugin list
```